Fatima, who manages a shoe retailer's online store, would like the back-office assistant to dig into deeper questions for her, and the engineer supporting her wants firm limits so that such work cannot run on indefinitely or repeat many times in one reply.

The merchant agent in Anthropic's `commerce-agents` repository offers this through three settings in its Messages API runtime, `merchant_agent_runtime`. With `enable_analysis` set, the module `analysis.py` builds the `run_analysis` delegate, whose loop is `AnalysisRunner`. Each run stops at `analysis_timeout_s`, which bounds its duration. The executor, the part that runs tool calls, allows `max_delegate_calls_per_turn` runs per turn, which bounds the count. While a run is under way, `progress` events carry its status lines, so Fatima's portal can show them as she waits.